A bot following the partner-built Zoom plugin's RTMS overview sends two values as headers when it connects for real-time media, an access token and a session ID:

```javascript
headers: {
  'Authorization': `Bearer ${token}`,
  'X-Zoom-Session-ID': sessionID
}
```

These go into a WebSocket created with Node's `ws` package and pointed at `wss://rtms.zoom.us/ws`. The snippet is only a quick overview; the plugin names `rtms/examples/rtms-bot.md` as the place for the comprehensive implementation.